**Filtering the collector for scan verdicts**

An observability engineer at a regional newspaper group receives a stream of logs from Claude Desktop on third-party (3P) and needs a dashboard panel showing only the verdicts on staff uploads. She doesn't know what to match on.

Skill scanning, which checks uploads for malicious content, reports through log records sent to the organization's OpenTelemetry collector once `otlpEndpoint` is set. The record body tells her what was scanned:

```
custom3p_skill_scan_completed
custom3p_plugin_scan_completed
```

The first body marks a scan of a skill. The second marks a scan of a plugin and applies in Claude Desktop 20.10192.0 or later, the version from which scanning also covers plugins that users upload. Matching both strings gives her the whole picture. If the panel stays empty, she checks `otlpDesktopLogLevel`, since no scan records are sent while it is `off`.